# Release engineers' questions about Plugins API permissions

These answers are for teams that publish plugins to a Claude Enterprise organization from their own pipelines with an Enterprise Admin API key. A scope is a permission attached to that key.

**What can my pipeline do with `write:plugins`?**
It can call all `POST` and `DELETE` endpoints of the Plugins API. That means creating a plugin, adding a version, changing which version is served, deleting a plugin, setting and removing installation settings, and setting a marketplace's default. Marketplace validation is included too.

**Does write access imply read access?**
No. A key holding only `write:plugins` has no reads at all.

**My job uploads a version and then fetches the plugin to confirm. What does it need?**
Put both `read:plugins` and `write:plugins` on the key. One key can hold several scopes, so a second key is unnecessary.

**What does `read:plugins` add?**
All the `GET` endpoints, archive downloads among them. Like the write scope, it also permits marketplace validation, so a job that only checks marketplace content can run with either one.

**The new version is stored, so why do members still have the old one?**
Fetch the plugin with `GET /v1/organizations/plugins/{plugin_id}` and compare three fields. When `served_version_pinned` is `true` and `served_version_id` is not the same as `latest_version_id`, the plugin is pinned to an earlier version, and the newest one is kept without being served. Choosing the served version, whether to promote or roll back, goes through `POST /v1/organizations/plugins/{plugin_id}` and needs `write:plugins`.

**Can the same key publish to a sibling organization under our parent organization?**
It cannot. Keys with `read:plugins` or `write:plugins` act only on the organization where they were created.